**A misleading HTTP 404 after switching claude.ai accounts**

Before Claude Code 2.1.234, switching a computer's sign-in to another claude.ai account or organization could surface hours later as a misleading HTTP 404. The release replaced that with a stop within seconds and a stated reason. It also let an effort level chosen on a phone or at claude.ai/code take effect in terminal-hosted and Desktop/VS Code-hosted sessions, with each session publishing its effort level to connected clients. Both changes belong to Claude Code's Remote Control feature.